**Troubleshooting: Delete project fails on a project in the new projects experience**

These entries cover the Compliance API's Delete project endpoint, available to Claude Enterprise organizations, when the target is a claude.ai project in the new projects experience. The main question after a failure is whether anything was removed, and the status code helps answer it.

**Symptom: 409 Conflict.**
The project has a session that blocks the delete. One such case is the session of a thread connected to the project owner's computer. The call deletes nothing, so the project and its sessions are as they were before the request.

**Symptom: 409 Conflict on a very large project.**
Size can be the cause. A project holding more than 5,000 sessions can be refused with the same 409, and again nothing is deleted.

**Symptom: 503 with no error code.**
Unlike a 409, this response can follow partial progress. Some sessions may already be deleted, and they stay deleted. Projects with many sessions can need several calls to finish. Provided the response lacks the `x-should-retry: false` header, repeat the call with backoff, leaving longer gaps between attempts. The same treatment applies to any other 5xx response and to a timeout.

**Symptom: 429.**
This status can also arrive after part of the project's sessions are gone. If `x-should-retry: false` is absent, pause for no less than the number of seconds in `retry-after` and call again. Back off when the 429 recurs.

Because a 503 or 429 can follow permanent session deletions, export whatever must be kept before the first Delete project call, not after a failure.